**Windsor.ai plugin for Claude: just the big ad and social networks, yes?**

No, its coverage is wider than that. The Claude marketplace listing for Windsor.ai Ads and Marketing Data opens with sources such as Instagram, Meta Ads (Facebook Ads) and Google Ads, then adds LinkedIn, Shopify, Google Merchant Center, Amazon, Threads, Microsoft Ads, GoHighLevel, HubSpot, Salesforce and Stripe. After those ten names, the listing says the plugin also covers "the rest of Windsor.ai's 350+ sources". That count of 350+ is the listing's own figure. A team whose data sits in Shopify, HubSpot or Stripe can analyze it with the same plugin that it uses for ad campaigns.